Java and Rust developers who need Claude rate limits chain method calls that differ only in casing. Organization limits are at `client.organization().rateLimits()` in Java and `client.organization().rate_limits()` in Rust, while workspace limits are at `client.organization().workspaces().rateLimits()` and `client.organization().workspaces().rate_limits()`. Go and C# share one capitalized spelling without parentheses: `client.Organization.RateLimits` for the organization and `client.Organization.Workspaces.RateLimits` for workspaces. These accessors are how the four Anthropic SDKs expose the Admin API's Rate Limits API.